Conditions of Employment, in the offer letter template of the job-post-builder skill in Anthropic's Small Business plugin, lists four things the offer is contingent upon. The first two are successful completion of a background check and satisfactory reference checks, each deleted if not applicable. The third is verification of the candidate's legal right to work in the relevant country or jurisdiction. The fourth is execution of the company's standard Confidentiality and Intellectual Property Agreement, enclosed or provided separately.